**Which span is my own function, and can I see what Claude passed to it?**

Look for `anthropic.custom_tool_use <name>`, for example `anthropic.custom_tool_use get_weather`. Tool span names consist of the tool kind, a space, then the tool name. In the Claude Python SDK's OpenTelemetry tracing (beta), this INTERNAL span has `gen_ai.operation.name=execute_tool` and represents your function running under `client.beta.messages.tool_runner()`.

Inputs and outputs appear in content mode, which you enable on the client:

```python
content_client = anthropic.Anthropic(open_telemetry={"traces": {"content_mode": "content"}})
```

`gen_ai.tool.call.arguments` then holds the input, such as `{"city":"San Francisco"}`, and `anthropic.tool_result.content` holds the output. Keep production on `metadata_only` unless your data-handling policy covers exporting prompts.